Amara, a platform engineer, wants Claude Code usage data from one repository sent to her team's monitoring system. She adds the export variable to the repository's Claude Code settings, next to other environment variables that work fine, and no data arrives.

Settings files can hold environment variables in an `env` block, but Claude Code restricts some of them. A telemetry export variable in `env` doesn't take effect from shared project settings (`.claude/settings.json`) or project local settings (`.claude/settings.local.json`), apart from a few off values.

Moving the variable from the shared file to the local file changes nothing, and trusting the folder doesn't help either: most `env` values in the shared file apply once a teammate trusts the folder, but telemetry export variables, other than those off values, never apply from it. Amara has to set the variable outside those two files.